**The `system` prompt as a test trigger**

`system` is part of every thinking block's prefix, the content that the Claude API's prefix check compares, so changing or adding it makes existing blocks fail. That offers a deliberate test for Claude Fable 5.1, Claude Opus 5.5, Claude Sonnet 5.5, and Claude Haiku 5.5, where a failure may bring a 400 error or none. Take a conversation holding a thinking block from one of them, alter `system`, and send it to that same model with the beta header `thinking-binding-controls-2026-08-01` and `prefix_mismatch_behavior` unset. The response shows which case that request got.